A tutoring platform built on Claude Managed Agents groups each partner school's secrets together. When a partnership ends, the offboarding script has to retire that whole group. The developer wrote one function named `remove` and expected archiving to be a flag on the delete call.

Those groups are vaults, which store credentials that Anthropic manages on the developer's behalf, and the API gives them two distinct operations with different methods and paths:

```
DELETE /v1/vaults/{vault_id}           DeleteVault
POST   /v1/vaults/{vault_id}/archive   ArchiveVault
```

The script therefore has to pick one endpoint or the other. In the TypeScript SDK the pair is `client.beta.vaults.delete` and `client.beta.vaults.archive`, and in Go it is `client.Beta.Vaults.Delete` and `client.Beta.Vaults.Archive`. Managed Agents is in beta, so requests made without an SDK carry `anthropic-beta: managed-agents-2026-04-01`.